**`reasoning_effort` in Claude's OpenAI SDK compatibility layer**

The `reasoning_effort` field is ignored by the Claude API's OpenAI SDK compatibility layer, the feature that lets official OpenAI SDKs call Claude models. Setting it has no effect on the request. The field is an example of a wider pattern: beyond the specific cases that return a 400 error, such as an `input_audio` content part, most fields that the layer doesn't support are ignored without any error.